**`Unexpected role "system"` on a gateway alias**

A `400` like `Unexpected role "system"` can appear when an LLM gateway alias points at a model released before Claude Opus 4.8. Claude Code puts some reminder and attachment text into `messages` as `role: "system"` entries, without a beta header, for Claude Opus 4.8, later releases and unrecognized model IDs, and an alias can fall in that last group. After the rejection, Claude Code tries again with the system messages removed. To keep them from being sent on such an alias, the administrator's distributed settings need a `modelOverrides` entry.